Copy and paste is how a podcast studio currently keeps its show-notes instructions in sync. The producers edit a template stored as a prompt on a Model Context Protocol (MCP) server, and a developer pastes the text into Python strings whenever it changes.

Fetching the prompt at run time removes that step. The developer's own MCP client retrieves it with `get_prompt`, and the Anthropic Python SDK helper `mcp_message` converts each MCP prompt message into Claude API message format. Prompts call for these client-side helpers, since the `mcp_servers` API parameter is meant for remote servers where only tools are needed.

```python
from anthropic.lib.tools.mcp import mcp_message

prompt = await mcp_client.get_prompt(name="my-prompt")
response = await client.beta.messages.create(
    model="claude-opus-5-6",
    max_tokens=1024,
    messages=[mcp_message(message) for message in prompt.messages],
)
print(response)
```

Here `client` is `AsyncAnthropic()` and `mcp_client` is an initialized `ClientSession`. The helper ships in the `mcp` extra (`pip install "anthropic[mcp]"`), which requires Python 3.10 or later.